**Q: I usually copy Claude's tables out of the chat and paste them into Excel. Is that how I'd build a SOC 2 control matrix for our auditors?**

There is a shorter route. In the Claude desktop app, Claude can write files directly to your folder, so you don't have to copy output from the conversation. Ask Claude Cowork to create the control matrix, which maps each control to its supporting documents, as an Excel file you can share with auditors:

```
Create a spreadsheet in this folder mapping each SOC 2 control to the
documents that support it. Include columns for control ID, description,
evidence documents, and coverage status.
```

This works well as a follow-up once Claude has reviewed and categorized the audit folder.